# The two clocks on a Message Batch

A Message Batch, a group of Claude Messages requests processed asynchronously by the Message Batches API, is subject to two separate time limits. The first governs processing: the batch expires if it does not complete within 24 hours. The second governs downloads: results are available for 29 days, measured from when the batch was created. Past that point the batch can still be viewed, but its results can no longer be downloaded.